To see custodial holdings, real-time holdings or a summary of profit and loss (P&L) across several Clear Street accounts, a user can ask Claude rather than pull a report. A request such as "Summarize P&L for my entity this month" is one of the sample questions offered for this kind of work. Claude gets the data through Clear Street Studio, a connector in the Claude marketplace.